Imani's company runs Claude Code through Amazon Bedrock. Last week she ran `/feedback` about a recurring problem, and her Anthropic account representative says nothing ever arrived.

That is expected. With a third-party provider such as Amazon Bedrock or Google Cloud's Agent Platform, or when no Anthropic credentials are configured, Claude Code's `/feedback` command doesn't send the report to Anthropic. It writes a local archive under `~/.claude/feedback-bundles/`. Known API key and token patterns are redacted before the archive is written.

The report stays on Imani's machine until she moves it herself. She finds the file:

```bash
ls ~/.claude/feedback-bundles/
```

Then she either sends it to her Anthropic account representative or attaches it to a support request.